While reviewing a colleague's Claude agent, security engineer Lev noticed that the note-saving code accepted any path beginning with `/memories`. He tried `/memories/../../secrets.env`, and the code went straight to a file of secrets.

The agent uses the Claude API's memory tool, where Claude sends commands and the developer's code reads and writes the notes using whatever path Claude sends. Lev's path has the right prefix, but each `..` means "go up one folder," so it leads out of the memory folder. Leaving a folder this way is called path traversal, and code that follows such a path lets Claude read, change or delete files that were never notes.

The fix is to check every path in every memory command before the code reads, writes or deletes a file. A `rename` command carries two paths, and both need the check.